A consultant runs the same Claude API beta request for two clients. It goes through for the first one and is refused for the second, a publisher whose organization manages its own encryption keys. She must tell the publisher why.

The refusal arrives with HTTP status 400 and the error code `cmek_operation_unsupported`. According to the Claude API's Beta reference, this code means that the request is not supported for an organization that uses customer-managed encryption keys (CMEK). The cause is thus the combination of that request and the publisher's key arrangement.

Its `details` object has the type `BetaCMEKOperationUnsupportedErrorDetails`:

```json
{"error_code": "cmek_operation_unsupported"}
```

She keeps it apart from `cmek_not_ruled_out`, another status 400 code, which applies to an organization that *may* use customer-managed encryption keys. For the publisher, she writes that this request is unsupported while the organization uses them.